Auditors can be given a PDF showing how a Claude Enterprise organization's settings compare with Anthropic's recommendations, with markings for which controls an Owner confirmed and which were checked automatically. The document is not a security certification. To create it, open the security center in a web browser, select "Download report," and save the report in PDF form.